**Meeting an unfamiliar entry in a bundle**

A parser walking an entry bundle, a run of raw entries from the beta Access Transparency transparency log on the Claude Compliance API, must not guess at content it does not recognize. Two conditions call for rejection: a first byte that names no schema the parser knows, and a `type` other than `anthropic_access` or `cmek_preserve`. Added fields, added event types, and rule changes are never slipped into an existing schema. Each of them ships under a new value of that first byte, the leaf version byte.